**Code execution results when client tools are called in parallel**

A code execution call, in which Claude runs a command in Anthropic's sandbox, does not always get its result in the same Claude API response. If Claude calls one of the application's client tools alongside it, the API returns the code execution call and leaves out the result. The application then runs its own tools and sends back their `tool_result` blocks. The missing code execution result is delivered in a later response.